The baseline research agent of the Claude Cookbook context engineering notebook (March 20, 2026), meaning the agent run with no context management, completed its task in 5 turns. Along the way it made 8 file reads and recorded 2 notes. Context peaked at 335,279 tokens, counting cached tokens. That peak fit inside the 1M-token window the run used, yet it was far above 200K, the limit of earlier models.